# How to go from a first MCP contribution to Member

The Model Context Protocol (MCP) project describes its roles in SEP-2148, the MCP Contributor Ladder. SEP stands for Specification Enhancement Proposal, and this one is a Final process proposal created on 2026-01-15, preserved as a record of the design as accepted.

**Step 1: Contribute something.** The first rung, Contributor, has no formal requirements. You become one by opening an issue or discussion, submitting a pull request (PR), joining working group discussions, improving documentation, or helping other community members.

**Step 2: Find your footing.** Read the Contributing Guide at modelcontextprotocol.io/community/contributing, join the community channels on Discord and GitHub Discussions, search for issues tagged `good-first-issue` or `help-wanted`, and attend working group meetings.

**Step 3: Build a record.** The next rung, Member, is for established contributors. It calls for multiple contributions in code, documentation and/or community work, at least one merged PR or accepted contribution, and ongoing engagement rather than one-off work. The minimum is 2-3 months of active participation. That period is a floor, and advancement can take longer.

**Step 4: Secure your account.** Turn on two-factor authentication on GitHub, because Member status requires it.

**Step 5: Line up sponsorship.** Two routes exist. Either two existing Members or Maintainers from different organizations sponsor you, or a single Core Maintainer or Lead Maintainer does. Two sponsors from the same organization do not satisfy the first route.

**Step 6: Clear the objection window.** Member status also requires that no existing Member objects within 7 days.